Sofia is adding a preferences panel with a "test my microphone" button to a Linux app for remote music lessons, and she typed every getter with a lowercase first letter. One of them is different. In the Zoom Video SDK for Linux, the settings getters on the main `IZoomVideoSDK` interface are `getAudioSettingHelper()`, `getVideoSettingHelper()`, `getShareSettingHelper()`, `getNetworkConnectionHelper()` and `GetAudioDeviceTestHelper()`. The audio device test getter starts with a capital G. Its return type also orders the words differently: `IZoomVideoSDKTestAudioDeviceHelper*`, the helper for audio device testing. The Linux API reference in the partner-built Zoom plugin's video-sdk skill shows this exact spelling.

```cpp
void openPreferences(IZoomVideoSDK* sdk) {
    IZoomVideoSDKAudioSettingHelper* audio = sdk->getAudioSettingHelper();
    IZoomVideoSDKVideoSettingHelper* video = sdk->getVideoSettingHelper();
    IZoomVideoSDKTestAudioDeviceHelper* test = sdk->GetAudioDeviceTestHelper();
}
```